**Annotated go decision from the grant-rfp-writer skill**

Anthropic's Small Business plugin includes grant-rfp-writer, whose go/no-go reference wants every bid decision short and explicit about its reason. The sample go decision covers five checks, then gives a recommendation and a flag:

```
GO — Riverbend adult literacy expansion, State DOE, due Sep 15

Eligible: 501(c)(3), in-state, current registrations.
Mandatories: all met. Match is 10% in-kind, coverable with volunteer hours.
Mechanics: 20 pages, portal registration active, questions due Aug 8.
Capacity: 24 working days. Reimbursement basis — cash flow is the real risk.
Odds: no incumbent, new program. Award USD 180k over 2 years.

Recommend go. Flag: get the DOE portal password confirmed this week.
```

**Mandatories.** Evaluators, the reference says, are usually required to reject on a missed "must" but only allowed to score down a missed "should." Confusing them kills a winnable bid or wastes an evening on a dead one.

**Mechanics.** These items do not disqualify in themselves, but they determine whether the deadline can be met. They are the deadline with its time zone and working days left, portal registration, format constraints, forms and signatures, and the question deadline, usually well before submission and the only chance to resolve an ambiguity. A pre-bid conference or site visit is sometimes mandatory, and skipping it disqualifies.

**Capacity.** Reimbursement cash flow is one of four delivery factors, alongside staff availability, reporting burden against admin capacity, and geographic reach. Winning undeliverable work is judged worse than losing, since it harms the past performance that wins later work.

**Odds.** Reached only after the other four checks pass, this one weighs the incumbent, scope alignment, competition, honestly counted cost to bid, and award size against effort. A recompete against a satisfied incumbent is usually a no. Open competitions can draw hundreds, and set-aside pools are smaller.